Over two years, the instructions for a gym chain's membership assistant collected "verify twice," "be maximally thorough," a homemade notes block for reasoning, and cancellation rules that disagree. It now runs on Claude Opus 5, costs too much, and gets some freezes and refunds wrong.

A prompt audit, which removes patterns written for older models, addresses both symptoms, though different lines drive each. Anthropic measured the patterns separately on Claude Opus 5 across 44 support tickets in early August 2026. Removing "verify twice" cut the cost per ticket by a third, and removing "be maximally thorough" cut it almost as much. Removing the retired thinking setting, the contradictory rules, and the hand-rolled scratchpad each restored 7 to 11 points of accuracy.

For the bill, the developer deletes the two exhortations. For the wrong answers, the notes block, the conflicting rules, and any retired thinking setting go.